**`file_upload` is enabled, `confirm` is wired up, and nothing ever gets attached. What else is there to switch on?** *I figured the `configs` flag was the whole story.*

You are missing the file policy. In the browser toolset of Anthropic's Python and TypeScript SDKs (beta), the `configs` entry only turns the member on. As long as no `file_policy` (TypeScript: `filePolicy`) is passed, the SDK refuses every upload that gives a path. Uploads that give a document ID are refused as well, so switching to IDs doesn't get around it.

Pass a `BetaLocalFilePolicy` in Python or a `BetaNodeFilePolicy` in TypeScript, with a single upload directory containing only the task's files. These shipped policies protect a browser that shares the SDK process's filesystem; a remote browser uses the setup for remote and hosted browsers.